Coordinating work across Claude from one app became easier in December 2026, when Anthropic said that users could now launch a project or a Claude Code session from its proactive work agent and pick what it may read and act on. Messages from the agent to those sessions and projects no longer need a permission card every time, and each one is checked by Auto mode. Significant requests are still meant, by design, to come to the user. The app is Claude Duet.